**Who controls what on Claude Models on Google Cloud (Anthropic managed)**

Claude Models on Google Cloud (Anthropic managed) is the Claude API, operated by Anthropic and reached through a Google Cloud project. Responsibility is divided between the two companies, and knowing the division tells a developer where to look for a number.

Model capacity follows the Claude API. The size of a model's context window on this offering matches its size on the first-party Claude API, so an application ported between the two needs no new context budget for the same model.

Throughput belongs to Anthropic. Anthropic manages the rate limits, and it also applies ramp limits. A ramp limit caps the speed at which an Anthropic organization's token usage on a given model can grow, so it concerns the growth of traffic in addition to the rate limits themselves.

Payment runs through Google Cloud Marketplace. Anthropic meters the usage and passes it to Google Cloud in a unit called the Claude Consumption Unit, each worth $0.01 USD. A charge of 1,000 units is therefore $10. The amounts show up on the Google Cloud bill, and no second invoice arrives from Anthropic.

Because the purchase goes through Marketplace, it interacts with an existing Google Cloud spend commitment. Usage of Claude Models on Google Cloud (Anthropic managed) counts toward that commitment in the same manner as any other Marketplace purchase.

In practice, a question about context size has the same answer as on the Claude API, a question about rate limits goes to Anthropic, and the amount owed is found on the Google Cloud bill.